**How many AI agents do Balyasny's teams actually run?**

Some teams at Balyasny Asset Management (BAM), the global multi-strategy investment firm, were already running over 300 agents, according to Chief AI Officer Charlie Flanagan in an interview with Anthropic published September 17, 2026. Those agents constantly analyze new data and information. Flanagan named two benefits for the teams that work this way: they reach insights faster, and they do not miss anything. The figure of over 300 describes some individual teams. For the firm as a whole, he said that BAMAgent, BAM's internal platform for securely deploying agents into approved enterprise workflows, supported thousands of autonomous agents working 24/7.